**True or false: five claims about self-hosting Claude Managed Agents workers**

Each statement concerns the beta self-hosted workers, the processes that claim session work from a queue and run it on your infrastructure. Decide before reading the answer.

**1. "The `ant` CLI worker is a full substitute for an SDK worker."**
False. The two overlap on always-on polling and on running one sandbox per session. Webhook-triggered operation and custom tools are available only in the Python, TypeScript, and Go SDK workers.

**2. "A webhook-triggered worker never polls."**
False. Its handler wakes on `session.status_run_started` and then starts polling. What it removes is the idle poller, and the price is a webhook endpoint that must be reachable by Anthropic.

**3. "On macOS, passing `~/workspace` as the working directory is enough."**
False. Creating `~/workspace` is the right move, since the read-only root volume keeps `mkdir` from making `/workspace`. The SDK doesn't expand `~`, however, so supply the full path that `echo ~/workspace` prints. On any new host, the directory must exist before the worker starts and be writable by the worker's user.

**4. "With Claude Models on Google Cloud (Anthropic managed), I should write my own worker."**
True. Users of that offering implement their own worker in place of the CLI or SDK worker.

**5. "A transcript disappears when its session finishes."**
False. Sessions are stateful resources, and a transcript stays until you delete it. Managed Agents is not eligible for zero data retention (ZDR), with an exception for self-hosted Managed Agents under Legacy ZDR.